Some organizations in a Claude for government deployment create seat tiers of their own. A seat entitles one person to use Claude, and a tier is the category that the seat belongs to. These organizations can do without the billing account's stock of purchased seats that tenant administrators otherwise share out on the Seats page, known as the seat pool.